**I'm building a read-only dashboard of our Claude skills. Which calls can it use without changing anything?**

The Claude Platform Skills API has four read operations, and all of them use `GET`:

| Operation | Path |
|---|---|
| List Skills | `/v1/skills` |
| Get Skill | `/v1/skills/{id}` |
| List Versions | `/v1/skills/{id}/versions` |
| Get Version | `/v1/skills/{id}/versions/{version}` |

They line up with the screens a dashboard usually has. List Skills feeds the overview, Get Skill feeds a page for one skill, List Versions fills that skill's version list, and Get Version backs the view of a single version. The remaining operations create with `POST` or delete with `DELETE`, so a read-only tool leaves those out.